Neither the Verification Portal nor the account team should receive a confirmation that the current organization is free of protected health information (PHI) from a company that holds both Legacy Zero Data Retention (ZDR) and a Business Associate Agreement (BAA) with Anthropic. The right step for a company with that pair of arrangements is to use a new organization, and to set up there the beta offering named Enterprise Frontier Safeguards (EFS).